A meeting-notes company is moving its website and sign-in callbacks to a new domain. Its live Linked billing app (Claude Platform OAuth, beta), which bills Claude requests to customers' linked organizations, has to follow. In the Claude Console:

1. Edit the homepage, or the name, on the **Appearance** tab, and redirect URIs on the **Settings** tab.
2. Click **Save changes**. Nothing is stored yet; a dialog box opens first.
3. If the dialog shows **Prove your domain**, work through the named domains individually. Add each one's DNS TXT record, click **Check**, and once it reads **Proven**, click **Next domain** or **Continue**.
4. Click **Save and send** to save the edit and submit it for review.

New connections are limited to test users until Anthropic approves. With invoiced billing, no review starts.